**Q: A colleague says having a second model grade our agent's output is the most dependable check we can add. Should I believe that?**

Anthropic would disagree. The technique is called "LLM as a judge," and it means having another language model judge an agent's output based on fuzzy rules. In "Building agents with the Claude Agent SDK" (September 29, 2025), Anthropic says it is "generally not a very robust method" and can have heavy latency tradeoffs.

The article still sees a place for it: applications where any boost in performance is worth the cost. Its example is an email agent with a separate subagent that judges the tone of drafts to see whether they fit well with the user's previous messages.